**How an API rate limit failure looks in an MCP task**

A tool running as an MCP task (an asynchronous handle polled by the client) exceeds an API rate limit, and execution ends in a JSON-RPC error. A client finds the details by reading the JSON-RPC response's `result` object, which contains these fields among others:

```json
"status": "failed",
"statusMessage": "Tool execution failed: API rate limit exceeded",
"error": {
  "code": -32603,
  "message": "API rate limit exceeded"
}
```

This is the execution error example given in SEP-2663, the Tasks Extension proposal created 2026-04-27. That proposal is preserved as a Final record and leaves out subsequent changes to the MCP specification.